Results of a Claude eval hill-climb can go missing in two ways: they were only ever printed to a run log, or they were saved on a machine that later disappeared, such as a CI runner or a remote session. The `/claude-api hillclimb` loop guards against both. Every number to be reported, including privately authored held-out cases with their raw results, is written into the round's directory, and on ephemeral sessions that directory is also copied to longer-lived storage. The directory is `vN/`.